Three timestamps appear on an Open Cybersecurity Schema Framework (OCSF) 1.6.0 event built from an Anthropic Compliance API Security posture activity. The moment you stored the activity (`stored_at`), in milliseconds since the Unix epoch, goes in `metadata.logged_time`. An untouched RFC 3339 string such as `2026-11-12T15:04:32.517208Z` goes in `metadata.original_time`. The same instant as epoch milliseconds truncated to a whole number, here `1794495872517`, goes in `time`. Those last two both derive from the activity's `created_at` field.